**Chapter passage: the life of a span around a Claude session event in PHP**

An OpenTelemetry span has a beginning, a period in which it is current, and an end. Code that wraps an Anthropic PHP SDK call in its own span manages all three stages explicitly.

```php
use OpenTelemetry\API\Globals;

$tracer = Globals::tracerProvider()->getTracer('my-service');
$span = $tracer->spanBuilder('summarize_issues')->startSpan();
$scope = $span->activate();

try {
    $client->beta->sessions->events->send(
        $session->id,
        events: [
            [
                'type' => 'user.message',
                'content' => [['type' => 'text', 'text' => 'Summarize the open issues']],
            ],
        ],
    );
} finally {
    $scope->detach();
    $span->end();
}
```

The beginning takes three statements. `Globals::tracerProvider()` returns the registered provider, which hands out a tracer named after the service. The tracer's span builder starts a span called `summarize_issues`, and `activate()` makes it current, returning the scope that will later undo the activation.

During the middle stage the SDK does its work. Here `$client` is an `Anthropic\Client` and `$session` an existing session. The method `send()`, found in the SDK's `beta` namespace, receives the session ID first and then an `events` array. A user turn is an event of type `user.message` whose `content` is a list of blocks, in this case one text block.

Because the call runs while the application span is active, the resulting trace has three levels. Outermost is `summarize_issues`, within it the span for the SDK call, and within that the Claude API span.

The end belongs in `finally`, which PHP runs whether `send()` returns or throws. The order there is fixed in the pattern: detach the scope first, and end the span second.